An already approved user profile takes priority on the whole-application path for Enterprise Frontier Safeguards (EFS) on Claude Platform. That path calls for one user profile that's approved for your entire application. If you have a profile with that approval, continue using it. The rule holds even when setup creates an additional user profile along the way.